**I told PR Steward to stop, then pushed two more commits. I expected the push to wake it up again, but nothing happened. Did something break?**

Nothing broke. After you post a stop command such as `@claude stop` on a GitHub pull request, PR Steward removes its labels and confirms in a comment. It then stays stopped when you push or comment later, so new commits don't bring it back.

To restart it on that pull request, do one of these:

* Comment `@claude steward` at the start of a top-level comment
* Add the `claude-pr-steward-watching` label again, which is the label that marks a pull request PR Steward is watching

Both ways of restarting need write access to the repository.